**Operations runbook: treating `thread_not_found` as a routine event**

*Scope.* Services that send the `thread` field themselves on Claude Messages API requests, using the message threads beta (`message-threads-2026-08-12`). A thread is a short-lived, best-effort server copy of a conversation.

*What you will see.* A request with `"thread": {"type": "continue", ...}` returns a 404 error with the code `thread_not_found`. The API can no longer continue that thread.

*Why it is expected.* The API decides how long to keep a thread each time it stores a response, and developers have no control over that value. The planning figure is 5 minutes from the last stored response. The API might allow more, never beyond 1 hour and not necessarily the same from one response to the next, or the thread might end sooner than 5 minutes. Create and continue responses also carry no confirmation that the turn was stored, so an unstored turn surfaces one request later.

*What the service must do.*
1. Load its own record of the conversation. The application, not the thread, is the source of truth, so every message must already be saved.
2. Add the new messages that the failed request was sending.
3. Send all of it with `"thread": {"type": "create"}`, including `system` and `tools`.
4. Continue from the `id` of that response.

*What the service can skip.* Tracking expiry with a clock is unnecessary. Send the continue request and let the error trigger the replay.

*Exception.* Code built on the SDK thread helper gets the replay automatically.